Before letting her design agency's staff use Claude Cowork, IT lead Beatrix asks where the scripts Claude writes actually execute. She then wonders whether a good answer means staff can connect any folder without a second thought.

Cowork uses session isolation. Claude's work runs in an isolated environment on Anthropic's servers, separate from the user's computer and network, and the shell commands and code that Claude writes run inside that environment.

The answer to her second question is no. Isolation protects the computer, but it doesn't alter what Claude can read or do through the access a person has granted. If a designer connects a folder or an app, Claude can work with it, so Beatrix should treat those grants as a separate decision from where the code runs.